# Interview questions for an engineer who will own our agent sessions

Use these when hiring for work on Claude Managed Agents with async tools (beta, header `managed-agents-2026-04-01`). Each question lists what a strong answer contains.

**"We want async tools. Which of our existing features do we give up?"**
None of the usual ones. Permission policies, session budgets, subagents, advisors, workflow runs, defined outcomes, MCP servers, web fetch, scheduled deployments and OpenTelemetry spans are all supported. A good candidate adds that self-hosted sandboxes are supported too, but the worker has to be updated first.

**"A session budget is set to `"500"`. Is that the most the session can cost?"**
The amount is in cents, so it means $5, and it isn't a ceiling on the final figure. At the cap new calls don't run, yet scripts and calls that are already open can continue and add to the list cost until they end. A call that we allow at the cap runs as well.

**"The agent has been waiting for hours on an MCP Task. Is the thread idle?"**
No. An MCP Task is a long call that the MCP server runs as a task, and the thread keeps the `running` status for its whole duration. Runtime accrues during that time.

**"Name another case where a thread is `running` while it waits."**
Consulting an advisor model. The thread stays `running`, and a message can wait for the advice.

**"Does the advisor use async tools?"**
It doesn't. Async tools apply neither to an advisor's thread nor to the thread of an outcome evaluation.